The Meko plugin in the Claude marketplace includes five datapack tools among the 23 tools on its listing. Meko is a data-persistence cloud platform for hybrid teams of AI agents and humans, and agents reach it through a remote MCP endpoint. The datapack tools all share the `datapack_` prefix:

```
datapack_create
datapack_describe
datapack_list
datapack_update
datapack_delete
```